A successful Delete project call should not be read as a full purge of sessions. The Compliance API endpoint, available to Claude Enterprise organizations, deletes a project in claude.ai's new projects experience together with its remote sessions, yet some of those remote sessions can remain. If the project was upgraded from a classic project, sessions dating from before that upgrade can remain as well.